A log entry about a failed Claude API connection is more useful when it includes the cause. In the Anthropic PHP SDK, the reason for a connection failure or timeout is available as an underlying exception, though one does not always exist, and in that case the lookup gives `null`. To fetch it, catch `Anthropic\Core\Exceptions\APIConnectionException` and call its `getPrevious()` method.